# Error reference: git config failures during Claude Code worktree creation

Four errors concerning a repository's own `.git/config` can stop Claude Code from creating a worktree, the isolated working directory that `--worktree` starts a session in. Two of them mention filter drivers, which are shell commands defined in git config. Each error has its own fix.

| Error | Fix |
|---|---|
| `Could not read the repository git config to neutralize filter drivers` | Claude Code couldn't read `.git/config`, for example because of its permissions. Correct that and retry. |
| `The repository git config defines a filter driver whose name cannot be neutralized (contains "=" or a newline)` | Rename or remove that filter driver in `.git/config`, then retry. |
| `The repository git config has a conditional include (includeIf)` | Move the settings that the `includeIf` pulls in directly into `.git/config`, delete the `includeIf`, and retry. |
| `Git was not run: the repository's own git config sets <key>` | Move the key to your global git config if it is yours, or remove it if you don't recognize it, and retry once it is gone from the repository's config. |

The last two rows need detail. An `includeIf` in your global git config doesn't trigger the conditional include error, so leave that one alone. The `<key>` in the final error points Git LFS at a program to run; `lfs.customtransfer.<name>.path` and `lfs.standalonetransferagent` are examples. An unrecognized key may have been written by a tool or checkout you don't trust.